**"OAuth" set to "None" in the Enterprise Admin Console for Claude for M365**

Setting "OAuth" to "None" is half of the fix when an MCP server from the Enterprise Admin Console needs no authentication but shows "Connect" in the Claude for M365 add-in on a third-party platform deployment. The other half is adding at least one entry under "Headers", such as `X-Tenant-ID`. The server must allow that header, in line with the add-in's CORS requirements for connectors. An add-in that is already running can keep showing "Connect" until it reloads.